Ravi wrote a test case for his Claude Code plugin by hand and put it under `evals/`. He wants to run everything there and watch results arrive.

From the plugin root, with Claude Code v2.1.269 or later:

```bash
claude plugin eval .
```

This runs every case under `evals/`. As each run finishes, a progress line prints that run's score and the verdict of each grader, the pass/fail checks attached to the case.

Nothing starts until the directory is trusted. Because Ravi wrote the case manually, the command first asks `Trust this plugin directory? [y/N]`, and he answers `y`. The suite-writing command `claude plugin eval init` asks the same question when Claude Code doesn't already trust the directory. Someone who accepted it there sees `claude plugin eval .` start immediately.